**Q: Is it harmless to turn on fast mode for every agent and let self-hosted Claude Managed Agents sort out where it applies?**

No. An agent asks for fast mode by setting `speed` to `"fast"` (the field is `Speed` in C# and Go), and you should include the field only when two conditions both hold:

1. Your server accepts fast mode for the agent's model. If it doesn't, saving the agent fails with `fast speed not supported for model`.
2. Your inference provider, the service answering the model calls, actually serves that model in fast mode.

The second condition is easier to miss. When the provider doesn't serve the model in fast mode, the agent can be saved, but its turns can fail later. If either condition isn't met, omit `speed`.